A call pulls Grace, a deputy general counsel, away partway through setting up her AI review tool. She does not want to repeat what she has already answered.

The cold-start-interview skill, the setup interview of the ai-governance-legal plugin in Anthropic's claude-for-legal repository, lets her say "pause," "stop" or "let me come back to this." It then writes a partial configuration to `~/.claude/plugins/config/claude-for-legal/ai-governance-legal/CLAUDE.md` with this comment at the top:

```
<!-- SETUP PAUSED AT: [section name] — run /ai-governance-legal:cold-start-interview to resume -->
```

Unanswered fields get `[PENDING]` markers, which are distinct from `[PLACEHOLDER]`. When Grace runs `/ai-governance-legal:cold-start-interview` again, the skill has Claude name the section where she paused, confirm that her earlier answers are saved, and offer to pick up there or start over. Questions already answered are not asked again.